**Q: Claude Code pushed a long MCP call into the background. If I stop it, the server aborts the work, right? What if I just quit?**

Not necessarily. Run `/tasks` to follow or stop the background task. If you stop it, Claude doesn't get the result, and the MCP server may still finish the work anyway.

Quitting ends it too: the background task ends when you exit the session. That differs from MCP tasks, which are long jobs such as a build or report export that a server runs itself through the MCP tasks extension. MCP tasks on a remote server keep running after you exit Claude Code.